`client.Models.List()` is the Models API call in the Anthropic C# SDK that lists the available Claude models. It is awaited and returns a page object. Calling `Paginate()` on that page produces an asynchronous sequence, and `await foreach` walks through every result in it. Each item carries its model identifier in the `ID` property.

```csharp
var page = await client.Models.List();
await foreach (var m in page.Paginate()) { Console.WriteLine(m.ID); }
```

The loop above prints one model ID per line.